**Organizing media into folders from Claude**

Creating, moving, deleting and searching folders are four separate operations, and a connector in the Claude marketplace lists a tool named for each. Creation maps to `create-folder`, moving to `move-folder`, deletion to `delete-folder` and searching to `search-folders`. The connector that includes them is Cloudinary, an image and video connector listed at claude.com/marketplace/plugins/cloudinary-connector.